A marketing lead runs several outreach sequences at once and has lost track of which ones work. He wants to see what is running, how each one performs and what wording it sends.

His sequences are campaigns in La Growth Machine (LGM), a multichannel sales outreach platform. The La Growth Machine extension for Claude includes three campaign tools, which are named actions that Claude can call:

```
list_campaigns
get_campaign_stats
get_campaign_messages
```

The names line up with his three questions: `list_campaigns` for the campaigns themselves, `get_campaign_stats` for their statistics and `get_campaign_messages` for their messages. La Growth Machine's listing says the extension lets Claude list campaigns and analyze performance. He installs it, enters his LGM API key and asks Claude about his campaigns, with no coding required.